A platform that serves its own customers through the Claude API needs an identifier for each customer to include on the requests it makes for them. It gets one by registering the customer, and the result is an ID starting with `uprof_` inside an object whose `type` field always reads `user_profile`. That object is called a `BetaUserProfile`, and the call that produces it is the beta Create User Profile endpoint, reached with a `POST` to `/v1/user_profiles`.